**The `product` field in Get Plugin Usage**

`product` identifies which product produced a row's activity in the Claude API's beta Get Plugin Usage response (`GET /v1/organizations/analytics/plugins`). It is present only when the request grouped by `product`, using `group_by[]=product`. On this endpoint it takes just three values: `cowork`, `claude_code` and `chat_cowork_unified` (Chat and Cowork unified, Cowork's features inside claude.ai chat). Those are the only surfaces with plugin attribution.